**Q: My understanding is that the CoCounsel Legal plugin for Claude is strictly a research tool, so I shouldn't ask it to draft a form or email me about a case. Do I have that right?**

You do. The CoCounsel Legal plugin, which brings Westlaw Deep Research into Claude, is not meant for drafting legal documents, forms or templates. Commands to execute tasks are also outside its purpose, and its README in Anthropic's claude-for-legal repository gives "Send me an email about X case" as the example. One more exclusion applies even to research-like questions: general legal definitions that don't require current authority are not a fit. The plugin is for questions about U.S. federal and state law that call for a fully cited report.